**When will my uploaded file expire?**

*I uploaded something to the Claude API with `expires_in_seconds` set, and now I can't remember the value. Also, a different file shows null for its expiry. What does that mean?*

Read `expires_at` in the file's metadata, which `GET /v1/files` (List Files) returns for each file as part of its FileMetadata object. The value is an RFC 3339 datetime marking the moment the file expires and can no longer be downloaded. For a file uploaded with `expires_in_seconds`, it equals the upload time plus that number of seconds, so you don't need to remember what you passed.

A null `expires_at` means the file doesn't expire. A set value looks like `"2025-05-15T18:37:24.100435Z"`.